"Probably just an old binary," says a developer at a comic-book subscription service when the Access Transparency check rejects a signature. The guess holds in one case only.

On a checkpoint signature failure, `axt-verify`, Anthropic's verifier for the transparency log (beta), prints key hashes of 8 hex digits. Find the ECDSA key that Anthropic's published key fingerprints list as signing on the run date; on a planned rotation's switch date, use the old or new key, whichever the checkpoint names. If the served checkpoint has that key's hash and `axt-verify` prints a different ECDSA key as trusted, install the release that carries the signing key.

Every other case, including an unlisted hash, is a security finding. Checkpoints signed from February 5, 2027 also show the ML-DSA-65 key's hash, which never explains the failure unless the release has that key built in.